Someone on a museum's digital team prefers clicking to scripting, and has to retire the Amazon S3 bucket that served a Claude-based cataloguing aid for curators. The bucket shows as **Draining**, and `slab/` and `media/` are already empty.

The Claude Console handles this for Enterprise Frontier Safeguards (EFS, beta) customer-owned storage on Claude Platform. On the Data retention page, find the bucket under **Storage destinations**, open the row's menu, and select **Delete**. Should the Console refuse, the message that it shows gives the reason.

The row may linger. If it's still there after a few minutes, open its menu again and select **Finish deleting**. A row that's still listed after an hour is a case for the Anthropic account team. Once the row has gone, the team can remove Anthropic's access and then delete the bucket. The delete can't be reversed.